`CLAUDE_CODE_ENABLE_BACKGROUND_PLUGIN_REFRESH` applies to Claude Code's non-interactive mode. Set to `1`, it refreshes plugin state at turn boundaries once a background install has completed. The default is off, and the reason is caching: the refresh changes the system prompt in the middle of the session, which invalidates prompt caching for that turn.

```bash
export CLAUDE_CODE_ENABLE_BACKGROUND_PLUGIN_REFRESH=1
```